**Can I give each subagent its own spending limit in a Managed Agents multiagent session?**

*My coordinator delegates to three workers, and one uses a much cheaper model. I'd like a small budget for that one and a bigger one for the others.*

Per-thread caps don't exist in Claude Managed Agents (beta). A multiagent session has one session budget, and it is a single cap shared by every thread. A thread is the context-isolated event stream in which each agent runs, so the coordinator and all three workers draw on the same amount.

The cheaper model still matters. Each thread's consumption is priced at the model that served that thread, not at the coordinator's model. Your low-cost worker is therefore charged against the shared cap at its own model's prices.